A meeting bot at a small transcription startup crashes overnight and leaves nothing behind. Tomás, who maintains it, wants a written trail and a crash record the next time it happens.

The troubleshooting checklist for the Zoom Windows Meeting SDK, part of the partner-built Zoom plugin in `anthropics/knowledge-work-plugins`, shows two fields on the `InitParam` struct that provide this:

```cpp
InitParam initParam;
initParam.enableLogByDefault = true;  // Enable logs
initParam.enableGenerateDump = true;   // Enable crash dumps
```

Setting `enableLogByDefault` to `true` turns logging on, and setting `enableGenerateDump` to `true` turns on crash dumps. After the next run, Tomás looks for the logs in `%APPDATA%\Zoom\logs\`, which is the same folder as `C:\Users\[username]\AppData\Roaming\Zoom\logs\`. The checklist is written for SDK v6.7.2.26830.